The trace link of a Claude Managed Agents (beta) session is a `platform.claude.com` address made of a workspace segment and the session's ID. A program using the Anthropic Rust SDK can print it as soon as the session has been created:

```rust
let session = client.beta().sessions().create(params).await?;
println!("Trace: https://platform.claude.com/workspaces/default/agents/sessions/{}", session.id);
```

This form, with `default` after `/workspaces/`, applies when the API key is in the Default workspace. For a key that belongs to any other workspace, that workspace's ID is written in place of `default`.